**Q: Someone told me the CEO of Montgomery County Food Bank has Claude send donor thank-yous automatically, without looking at them. True?**

Not quite. Scott Burns, the food bank's President and CEO, reads each draft before it goes out. He built a donor thank-you skill in Claude for Outlook. To use it, he enters three details: the donor's name, the gift amount and the date of the donor's first gift. Claude drafts a personalized message in about a minute, and Burns reads it once and sends it. The Claude case study says the food bank used Claude skills to reduce email composition time while still personalizing messages to key large donors.